`user_profile_id` is a read-only String attribute of the `anthropic_beta_workspace` data source in the Anthropic Terraform provider. It gives the ID of the user profile attached to the Workspace, or null if the Workspace has none. An attached profile affects inference: every inference request through a Workspace that has a user profile must name that profile.